**kube-proxy's `--masquerade-all` and the egress gateway**

`--masquerade-all` is a kube-proxy option that rewrites pods' addresses, and that conflicts with the egress gateway of self-hosted Claude Managed Agents on Kubernetes. The gateway distinguishes one sandbox from another by pod address, so each address has to arrive unchanged. Address rewriting by the cluster's network, with this option as one example, is the probable cause when all requests through the gateway end in a `503` error.